# How to Produce Campaign Assets on the Canva Pro/Teams Path

These steps follow Stage 2 of "Retail Boutique Brief → Campaign", the worked example for the canva-creator skill in Anthropic's small-business plugin (GitHub repository anthropics/knowledge-work-plugins). The example takes a sample women's clothing boutique from content brief to scheduled social campaign. It assumes Canva Teams with no Enterprise tier, along with HubSpot Marketing Hub Professional.

**1. Start from the approved calendar.** It already states which asset each row needs: square posts for the Instagram feed, landscape posts for the Facebook feed and story assets for Instagram stories. Each row also carries a caption angle, which in the example ranges over product intro, social proof, offer urgency, education, brand story and lifestyle.

**2. Choose a template.** Claude lists matches from the owner's Canva library and asks for a decision:

```
Claude: I found 3 square-post templates in your Canva library:
  1. Boutique Square - Cream  (last edited Apr 2026)
  2. Summer Promo - Sand      (last edited Mar 2026)
  3. Product Feature Bold     (last edited Feb 2026)
  Which should I use for the feed posts?
```

**3. Open the design shells.** Once the owner picks a template, Claude creates shells, meaning designs that still need their content, and provides links to them.

**4. Fill in the designs.** On this path the owner adds the product photos and text in Canva, then gives Claude the design IDs.

**5. Review the previews.** Claude exports a PNG preview for each post and reports the links:

```
Exporting previews...
✓ Jun 2 feed post    → https://canva.com/export/abc123.png
✓ Jun 4 Facebook     → https://canva.com/export/def456.png
```

The owner in the example approves the previews, and the work moves on to caption drafts.